Tool search determines what a Claude 4.5 or later model sees at the start of a Claude API request. The initial context holds the tool search tool itself plus any non-deferred tools, meaning those without `defer_loading: true`. Deferred definitions are absent at that point. When the task calls for a tool that isn't loaded yet, Claude runs a search with the tool search tool to find it.